Token counts, cache counts and server tool request counts all appear in one place in Anthropic's sample response for the beta Claude Messages API. Tokens are reported as `input_tokens`, `output_tokens` and `thinking_tokens` inside `output_tokens_details`. Cache figures are `cache_read_input_tokens`, `cache_creation_input_tokens`, and `ephemeral_5m_input_tokens` and `ephemeral_1h_input_tokens` inside `cache_creation`. The counts `web_search_requests` and `web_fetch_requests` sit inside `server_tool_use`. Beside them are `speed`, `service_tier`, `inference_geo`, `fallback_credit` and `iterations`. The object that groups all of these is `usage`.